**Two Categories or Five: Relatedness Scales Compared**

The NIH/FDA protocol template in the clinical-trial-protocol skill (Anthropic's anthropics/healthcare repository) requires each adverse event (AE) to be assessed for its relationship to the study intervention or study participation. How specific that assessment is should suit the study design, and the protocol has to describe its method. Some protocols use a binary judgment while others use a scale, and the template's example text shows one of each.

**The binary version.** An AE is "Related" when any of three things holds: it is known to occur with the study intervention, there is a reasonable possibility that the intervention caused it, or there is a temporal relationship between intervention and event. Reasonable possibility means evidence suggesting a causal relationship. An AE is "Not Related" when there is no reasonable possibility of causation, no temporal relationship to event onset, or an alternate etiology (another cause) has been established.

**The five-category version.** Below Definitely Related and Probably Related, this scale separates three degrees of doubt:

| Category | What it means |
|---|---|
| Potentially Related | Some evidence suggests causation, such as onset within a reasonable time after administration, but the participant's clinical condition or concomitant events may have contributed. |
| Unlikely to be related | Timing makes causation improbable, and other drugs, chemicals or underlying disease give plausible explanations. |
| Not Related | The AE is completely independent of administration, and/or evidence shows it is definitely related to another etiology. |

**Where they differ.** "Not Related" appears in both, but on the five-category scale the clinician must document an alternative, definitive etiology; the binary definition lists an established alternate etiology as one of three routes. The longer scale also describes revision: an AE rated only "possibly related" soon after discovery can be flagged as requiring more information and later upgraded to "probably related" or "definitely related".